The Haiku, Fable, and Mythos families contribute nine models to the list that supports Claude structured outputs, where a JSON schema describes the output.

* Haiku: `claude-haiku-5-5`, `claude-haiku-4-5-20251001`
* Fable: `claude-fable-5-2`, `claude-fable-5-1`, `claude-fable-5`
* Mythos: `claude-mythos-5-2`, `claude-mythos-5-1`, `claude-mythos-5`, `claude-mythos-preview`

Some schema rules and limits differ on Claude 5.5 and earlier models.